**Egress rules for Bedrock and Agent Platform sessions**

Egress rules, the network rules that govern outbound traffic from your infrastructure, must allow the model provider's endpoints when Claude Code self-hosted sessions use Amazon Bedrock or Google Cloud's Agent Platform (formerly Vertex AI). If sessions can't reach those endpoints, the failure may not surface quickly: Claude Code can keep retrying for hours before the session shows an error. Self-hosted environments, which run cloud sessions on runners you deploy, are in public beta on Team and Enterprise plans.